**Q: Windows user here. I was told `/env` in Claude Code only affects Bash, not PowerShell. Still true? And why do some quoted commands now ask for permission?**

The first point is outdated. Claude Code 2.1.89 (April 1, 2026) made `/env` apply to PowerShell tool commands, where previously it only affected Bash.

The new prompts may come from the same release. On Windows, the PowerShell tool started prompting instead of auto-allowing when an external command's arguments contained both a double-quote and whitespace. Both have to be present for this rule to apply. The change was described as hardening for argument splitting in PowerShell 5.1, so the prompt is intentional.